A backend developer at a delivery company merged a change to a fee calculation after an automated review caught a rounding error. A week later, the same function failed on an empty order. He wonders how to ask a reviewing agent to keep digging in a spot that has already produced one bug.

One answer appears in `prompts/again.md`, a prompt in the `pr-review-crew` quickstart of anthropics/claude-quickstarts, where a crew of Claude agents reviews pull requests. The prompt sends the agent back over its review and applies to "each changed function or branch". Its wording is: "where you found one fault, look there for a second, different one".

Two details matter. The place to search is the one where the first fault turned up, and the target is a different fault, so restating the rounding error would not count. In his case, the agent would return to the fee function.